To compare a working copy of anthropics/terraform-provider-anthropic against `origin/main`, start at the root of the repository with Go and Terraform 1.15.0 or later installed. A second checkout of the provider is also required, and `git worktree` supplies it in `../old`. With that in place, `go run` launches the comparison tool, passing the seeds file, then the old checkout, then the current one:

```sh
git worktree add ../old origin/main
go run -C tools/tfcompat ./cmd/tfcompat -seeds "$PWD/tools/tfcompat/seeds.json" "$PWD/../old" "$PWD"
```

The tool started this way is `tfcompat`.